The monthly token count for a meal-kit company's substitution helper climbed, and its developer suspects that Claude Opus 5.6 is reasoning at length over simple swaps. He has been guessing from response times.

The Messages API reports the number directly. With adaptive thinking, where Claude decides for each request whether to think and for how long, the response's usage includes `thinking_tokens`, at `usage.output_tokens_details.thinking_tokens`:

```json
{
  "usage": {
    "output_tokens": 505,
    "output_tokens_details": {
      "thinking_tokens": 163
    }
  }
}
```

In this example, Claude used 163 thinking tokens on the request. Because the decision starts over for every request, one reading describes only that request. He should log the field across a sample of real traffic, then compare the values before and after any adjustment to see what the change did.